An inventory of one Managed Agents session's files needs two settings on the list request: the session's ID as the scope, and the beta `managed-agents-2026-04-01`. With the Anthropic Java SDK these go into `.scopeId(session.id())` and `.addBeta(...)` on `FileListParams` (package `com.anthropic.models.beta.files`). Passing the built parameters to `client.beta().files().list(...)` gives a page, and looping over its `autoPager()` visits the entries.

```java
var listParams = FileListParams.builder()
    .scopeId(session.id())
    .addBeta("managed-agents-2026-04-01")
    .build();

var page = client.beta().files().list(listParams);
for (var entry : page.autoPager()) {
    System.out.println(entry.id());
}
```